# Which identity does Claude Tag use? A guide by conversation type

Claude Tag is Claude working in a team's Slack workspace, on Team and Enterprise plans. Whose account it acts under, and who pays, depends on where the request is made.

| Conversation | Runs as | Access | Billed to |
|---|---|---|---|
| One-to-one direct message (DM), sender has connected a Claude account | The sender's account, attributed to the sender | The sender's personal connectors | The sender's seat |
| One-to-one DM, sender has no connected Claude account (not open to Slack guests, and only for a limited time) | Claude Tag itself | The access bundles a channel that person created in the workspace would get; no personal connectors | The organization |
| Group DM that includes Claude | Claude Tag's own service accounts | The workspace's and the organization's access, not any one channel's | The organization |

An access bundle is a set of connections, repositories, domains and plugins that is attached to the organization, a workspace or a channel.

The general rule is that channels and group DMs are the shared surface, where Claude Tag acts under its service identity, and one-to-one DMs are personal. That rule has two exceptions. When a member's own connectors serve that member's request in a channel or group DM, the work runs with the member's permissions and under the member's name. The second exception is the table's middle row: a one-to-one DM from someone without a connected account runs as Claude Tag.

Pull requests need separate attention. Even in a personal one-to-one DM, the Claude GitHub App is the author of any pull request, although from that DM it can reach only repositories connected on the user's own account.